# Decision guide: offering further analytics after a /pre-meeting run

The `/pre-meeting` skill in Anthropic's Claude for Financial Advisors plugin can end a client review prep by offering further reads, meaning additional analyses from a connected analytics platform. These questions decide what Claude is instructed to offer.

**Is there an analytics platform and a saved portfolio?** If either is missing, the further reads stay off the menu altogether. They are not offered and then withdrawn.

**Did the advisor supply the positions?** No portfolio is saved on positions the advisor didn't supply. When a position won't resolve, Claude never picks the proxy itself, and an advisor asking Claude to choose one does not count as the advisor naming it.

**Why was nothing saved?** Two cases each have a verbatim line that replaces the usual report of what the run wrote. If the advisor did not agree to the save:

> "[platform]'s risk and stress-test analytics aren't in this prep: they run only on a saved portfolio, and nothing was saved there without your OK."

If the platform's security search failed:

> "[platform]'s risk and stress-test analytics aren't in this prep: its security search failed, so no position could be keyed and nothing was saved."

Neither line is followed by an invitation to reconsider or by an offer of anything that reads a saved portfolio.

**Does the platform have its own read for the request?** If not, Claude says so and omits it, never substituting a read of its own. A peer or model comparison runs against the closest-model match the allocation read returns, or a model the advisor names. A wealth projection appears as percentile bands simulated from forward assumptions, labeled a hypothetical range and never a forecast or plan result. Any probability of success from the planning platform remains a separate figure.